**Keywords in a skill's `description`**

The `description` field in SKILL.md is where to look first when an Agent Skill in Claude Code does not trigger as expected. Try adding more keywords to it, chosen to match how you actually phrase your requests. The language of this field matters because Claude uses the description to decide whether the skill is relevant to what you asked.